# Incident review: a timeout that used up a message thread's fallback credit token

**Background.** A support assistant on the Claude API uses message threads together with fallback credit, the beta that lets a refused request be retried on another model without paying to cache the conversation twice. The same retry helper also serves requests made without threads.

**What happened.** A threaded request was refused and returned a token. The helper's retry timed out, so the helper sent it again with the same token. That attempt was served at the normal price in `best_effort` mode, with the reason `expired`, although only about a minute had passed.

**Cause.** The helper assumed that every token is reusable. A token normally lasts 5 minutes from the refusal and allows any number of uses in that time, within the organization and workspace that got the refusal. A token from a message thread allows 1 use, and a failure such as a timeout can consume it without saying so. The reason `expired` covers both an elapsed 5 minutes and a single-use token that can't be used, and neither case can be redeemed.

**Could the team have checked first?** No endpoint reads or revokes a token, and token counting rejects the `fallback_credit_token` field. Outside threads, the API stores nothing about a token at all.

**Changes made.**

- Thread tokens are treated as possibly spent after any failed attempt.
- Their retries create a thread or use none, and send the whole conversation with the `system` and `tools` in effect. A continue request can't redeem a token.
- `temporarily_unavailable` (the token couldn't be checked) triggers a resend of the same request.
- `reprice_unavailable` and `not_enabled` are only logged. They mean the request was served with no credit, appear in either mode, and leave nothing to change.